**Can't Terraform just read the stored secret back and compare it?** *I've run Terraform for years, and refresh normally catches this sort of thing. I swapped the value going into `secret_value_wo` on an `anthropic_beta_vault_credential`, touched nothing else, and expected an update.*

There's nothing for it to compare against. `secret_value_wo` is write-only in the Anthropic Terraform provider, so the earlier value was never saved in state or in a plan. Reading it from the other side isn't possible either, because the API never returns secrets. Terraform therefore can't detect that a write-only value changed, and your edit goes unnoticed.

Each write-only argument has a companion `_wo_version` argument for this purpose. Change the one that belongs to `secret_value_wo` along with the secret, and the new value is sent.